The `plugins` option of the Claude Agent SDK takes a list, so one session can load plugins from several locations at once. A plugin is a directory that extends Claude Code with skills, agents, hooks, or MCP servers. Every entry carries its own `path` and the type `"local"`, the only value the SDK accepts. This TypeScript example pairs a project-relative plugin with one at an absolute path:

```typescript
import { query } from "@anthropic-ai/claude-agent-sdk";

for await (const message of query({
  prompt: "Hello",
  options: {
    plugins: [
      { type: "local", path: "./my-plugin" },
      { type: "local", path: "/absolute/path/to/another-plugin" }
    ]
  }
})) {
  // Both plugins are available in this session
}
```